Suppose a dynamic workflow needs 5,000 agents over the course of one run on a self-hosted Claude Managed Agents server. The default total of `1000` is too small, and the run would end in an error when it requests more than that. A server with `store.backend: memory` can't be raised far enough, because its ceiling is `2000`. With `store.backend: postgres`, the ceiling is `10000`, so 5,000 fits. The value to raise is `workflows.max_agents_per_run` (`CMA_WORKFLOWS__MAX_AGENTS_PER_RUN`), whose minimum is `1`.